**`running` versus idle: the runtime meter in Managed Agents**

`running` is the session status under which runtime accrues in Claude Managed Agents with async tools. It accrues even when the agent does nothing but wait for a script or for a call that the server runs. A call that waits on you accrues no runtime once nothing else runs and the session is idle. After a refusal or error, scripts left open accrue runtime while they work, and can also accrue it while the server has them paused because the agent has a lot of unread output.